A craft brewery's developer is drafting the team wiki for an agent that remembers batch notes between sessions. Because the sandbox runs on the brewery's hardware, the draft claims that the notes feature has a different data-handling status from the hosted service. That line needs correcting.

The notes sit in memory stores in a Claude Managed Agents self-hosted sandbox, a beta feature. Managed Agents is not eligible for zero data retention (ZDR). One exception exists: self-hosted Managed Agents under Legacy ZDR. Self-hosting without Legacy ZDR does not qualify. For HIPAA there is no exception at all. Managed Agents is not HIPAA eligible, and that holds for all of its sub-features, memory stores in self-hosted sandboxes included. The wiki should read: ZDR not eligible, apart from self-hosted Managed Agents under Legacy ZDR; HIPAA not eligible.